Parameters, descriptions and logic for a Claude tool can share one Java file. A weather tool for the Anthropic Java SDK might expose `public String location` and `public Unit unit`, where `Unit` is an enum of `CELSIUS` and `FAHRENHEIT`, and compute its answer in an `execute()` method that the application calls. Each parameter carries its explanation on the field:

```java
@JsonPropertyDescription("The unit of temperature")
public Unit unit;
```

The tool's overall description goes on the class, as `@JsonClassDescription("Get the weather in a given location")`. Both are Jackson annotations from `com.fasterxml.jackson.annotation`.